Revisions to a differentiated lesson in later turns are re-rendered from working files, the `.html` and `differentiation.json` files written beside the Word documents. The teacher sees only the Word documents, but the working files are still needed. For that reason Claude is instructed to render directly into the output directory `$OUTPUT_DIR` and remove nothing that `render_all.sh` writes there. The instruction belongs to the Word path of the k12-lesson-differentiation skill in Anthropic's anthropics/k12-teacher-skills repository.